A gateway that refuses request-body fields it doesn't recognize can break inference completely for self-hosted Claude Managed Agents, with no model call succeeding. The risk applies when the server's traffic is bound for the Claude API, Microsoft Foundry, or a model gateway taking Claude API-style requests, because those calls include one extra body field. Confirm that your proxy or gateway lets `metadata.user_id` through before you route the server's model calls over it.